**The skill listing's character budget in Claude Code**

Claude Code's skill listing has a character budget. When many skills are installed, Claude Code shortens their descriptions so that the listing fits. The shortening can remove the keywords Claude needs to match a request to a skill. For a plugin author, a truncated description is one of the causes to check when a skill runs from its `/<plugin>:<skill>` command but Claude never invokes it for a plain request.